**Claude declined a query in my MCP client. Keep that query in the history or drop it?**

The client in the "Build an MCP client" tutorial drops it. A Messages API response whose `stop_reason` is `refusal` means Claude declined to answer. The client tells the user so and removes the query from the conversation, which keeps a follow-up from sending the refused query again. The TypeScript version records `historyLength`, the length of `this.messages` before the query was added, and rolls back to it:

```typescript
if (response.stop_reason === "refusal") {
  this.messages.length = historyLength;
  finalText.push("[The model declined to answer; the query is not kept in history]");
  break;
}
```

The line pushed to `finalText`, the client's output array, is the notice that the user reads.